**When rotating OAuth tokens in Python, `refresh_token` sits right beside `access_token` in the `auth` dict, yes?**

No, it goes one level down, inside a `refresh` object. In Claude Managed Agents (beta), `type`, `access_token` and `expires_at` are top-level keys of `auth`:

```python
client.beta.vaults.credentials.update(
    credential.id,
    vault_id=vault.id,
    auth={
        "type": "mcp_oauth",
        "access_token": "xoxp-new-...",
        "expires_at": "2099-12-31T23:59:59Z",
        "refresh": {"refresh_token": "xoxe-1-new-..."},
    },
)
```

The credential ID is the first positional argument, while `vault_id` and `auth` are keywords. `expires_at` takes a timestamp string like the one shown. Running sessions pick up the rotated tokens without a restart, since credentials are re-resolved periodically.